The lead-finder skill in Anthropic's Small Business plugin tells Claude that warm paths, meaning referral routes to a prospect, are worth hunting for. The method is to cross-check target companies against the owner's existing customer list, shared associations and overlapping geography. The skill's scoring guide gives two reasons: it says a referral route converts several times better than anything cold, and it says owners consistently underestimate how many such routes they already have.